**Picking the effort level afresh for a new model**

Start from the new model's recommended level and decide again how much effort the agent should use whenever you change models on Claude Managed Agents (beta). Skipping the decision hands it to a default, which applies if the new model accepts an effort level and which may not match what the Messages API uses by default for that model. Your choice goes in the `model` object of the update, under the key `effort` (`Effort` in C# and Go), for example `"effort": "medium"`.